A bookkeeping tool's lead agent tells a helper, "Extract the totals from the invoices we discussed." The helper has no idea which invoices are meant or what shape the result should take.

In a Claude Managed Agents multiagent session (beta), each subagent runs in its own thread, an isolated event stream with its own conversation history. Subagents see none of the coordinator's conversation. They share the container's filesystem, so the invoices are reachable, but only the delegated task tells them where to look.

Each task must therefore carry the paths, the constraints and the report format. A usable task names the input folder, says to skip voided invoices, asks for one JSON file per invoice under `/mnt/session/outputs/`, and requests a list of the written paths as the report. The developer adds a line to the coordinator's `system` prompt requiring these details in every handoff.